`PERMISSION_DENIED` is a Canva Connect API error code described in the canva-creator skill of Anthropic's small-business plugin. According to the skill's API reference, it means that a scope is missing or that the Canva account is on the wrong tier (Free, Pro, Teams or Enterprise). Scopes are the OAuth 2.0 permissions attached to the bearer token, such as `design:content:write` or `asset:write`. The skill tells Claude to check the tier and to ask the user to reconnect Canva with the correct scopes.